**Where does the reg-feed-watcher skill get its settings, and what happens if I haven't filled them all in?**

In the regulatory-legal plugin of Anthropic's claude-for-legal repository, reg-feed-watcher reads three things from `~/.claude/plugins/config/claude-for-legal/regulatory-legal/CLAUDE.md`: the watchlist of regulators, the materiality threshold that decides which items deserve attention, and the feed configuration. If a required value is blank or still reads `[PLACEHOLDER]`, the skill instructs Claude to flag that in the output and to be specific about what is missing, since a generic notice is ruled out. Each of the three values has its own fallback and its own message. Once the relevant values are populated, Claude is told to leave configuration unmentioned.